**Turning off the footer's color change and `done` count**

In a regular Claude Code session, the footer signals activity from agent view (research preview) in two brief ways. The count of waiting background sessions changes color as it rises or falls, or when a session finishes successfully. Text like `← 2 done` also appears when sessions finish successfully and none are waiting on you. In screen reader mode, the `←` hint and all its counts are hidden entirely. To drop only the color change and the `done` count, turn on the `prefersReducedMotion` setting.